**Matching session IDs across MCP servers, hooks and Bash after `--resume`**

On a Claude Code session resumed with the `--resume` flag, a stdio MCP server, a hook and a Bash command all see one identical session identifier. This consistency for stdio servers of the Model Context Protocol dates from release 2.1.163 on June 4, 2026. The shared value is found in `CLAUDE_CODE_SESSION_ID`.